Following complex instructions and grasping Japanese language nuances are two strengths that Anthropic's case study on Nomura Research Institute (NRI) attributes to Claude, whose Claude 3.5 Sonnet model topped NRI's internal benchmarks. The case study says the language comprehension makes Claude the optimal choice for NRI's document review system. The point about instructions, that NRI was surprised Claude could understand and follow them where other AI models had more trouble, was made by Yuki Kitamura, promotion leader in NRI's AI Center of Excellence (AI-CoE).